The local CLAUDE.md in Claude Code holds your personal notes for one repository only, and git ignores it. It is one of four locations for CLAUDE.md, the guidance file Claude loads at launch, and it is easy to overlook. A typical use is a refactor on your own branch, where you want Claude to keep certain architectural decisions in mind. Those notes would affect your whole team if they went into the shared project CLAUDE.md, so they belong in the local file.